**Bounding Claude Tag's service account without catching its neighbors**

Binding a Principal Access Boundary policy for a Claude Tag connection that uses a service account can sweep in more than intended, since the target contains every service account, workload identity pool, and Google Cloud agent identity in the project. Either place the service account in a dedicated project or narrow the binding with a condition on `principal.type` or `principal.subject`. Include the project itself among the policy's listed resources too, as permissions on service accounts are among those Google blocks. The target in this form is the principal set of the service account's project.